**`McpServerStatus` (TypeScript Agent SDK)**

`McpServerStatus` reports the status of an MCP server in the TypeScript Agent SDK. `name` and `status` are always present, and the remaining fields are optional. Each entry in `tools` has a `name` and may add a `description`, `annotations` and `_meta`. `source` requires Agent SDK v0.3.274 or later, and `_meta` requires v0.3.280 or later.

```typescript
type McpServerStatus = {
  name: string;
  status: "connected" | "failed" | "needs-auth" | "pending" | "disabled";
  serverInfo?: { name: string; version: string };
  error?: string;
  config?: McpServerStatusConfig;
  scope?: string;
  source?: string;
  tools?: {
    name: string;
    description?: string;
    annotations?: { readOnly?: boolean; destructive?: boolean; openWorld?: boolean };
    _meta?: Record<string, unknown>;
  }[];
};
```